**Everyone on the team shares one key**

A newsroom's research agent began as a two-person experiment, and the server's main key was pasted into a chat. Now forty reporters and several engineers use it, and the lead developer wants each person to come in as themselves.

For keeping callers apart inside one deployment of self-hosted Claude Managed Agents, take three steps:

1. Turn on single sign-on.
2. Map groups to the `developer` or `user` role.
3. Keep the server API key for administrators.

The newsroom would map its staff groups to those roles and stop handing out the server API key, which reaches every environment.

This separates callers, not trust levels. Every caller with a role can still run sessions in every environment of the deployment. If some workers reach systems that only editors may use, those workers belong in a separate deployment.